# How to keep AWS keys out of source files when calling Claude on Amazon Bedrock

Code that reaches Claude on Amazon Bedrock can be committed without any key in it. The pattern differs by language.

**Python and TypeScript.** The `AnthropicBedrock` constructors accept keys but don't demand them. Leave the keys out, and the client authenticates through the default AWS credential providers, among them `~/.aws/credentials` and the `AWS_ACCESS_KEY_ID` and `AWS_SECRET_ACCESS_KEY` variables.

**Java.** `BedrockBackend.fromEnv()` switches the client to Bedrock and to the default AWS credential provider chain. Read the reply with `message.content()`.

```java
AnthropicClient client = AnthropicOkHttpClient.builder()
    .backend(BedrockBackend.fromEnv()).build();
Message message = client.messages().create(MessageCreateParams.builder()
    .model("global.anthropic.claude-opus-4-6-v1").maxTokens(256)
    .addUserMessage("Hello, world").build());
```

**C#.** With `using Anthropic.Bedrock;` and `using Anthropic.Models.Messages;` in the file, await the credentials helper and throw if it yields nothing:

```csharp
AnthropicBedrockClient client = new(
    await AnthropicBedrockCredentialsHelper.FromEnv()
    ?? throw new InvalidOperationException("AWS credentials not configured."));
var response = await client.Messages.Create(new MessageCreateParams {
    Model = "global.anthropic.claude-opus-4-6-v1", MaxTokens = 256,
    Messages = [new() { Role = Role.User, Content = "Hello, world" }] });
```

Both samples call Claude Opus 4.6 on `bedrock-runtime`. On Bedrock it lacks support for API version `2026-10-21`, the latest SDK's default, so pin an SDK from before that version to avoid possible 400 errors.

**Boto3.** A model inventory script with AWS's Python SDK is keyless too. It prints base model IDs, the unprefixed names of all Claude models available through Bedrock:

```python
import boto3

bedrock = boto3.client(service_name="bedrock")
response = bedrock.list_foundation_models(byProvider="anthropic")
for summary in response["modelSummaries"]:
    print(summary["modelId"])
```